`expires_in` and `refresh_token_expires_in` are fields of the token refresh response in Claude Platform Linked billing (beta), and they give the lifetimes in seconds of the new `access_token` and the new `refresh_token`. In Python, `response.json()` on the reply from `https://auth.claude.com/v1/oauth/token` yields them. The returned refresh token replaces the one that you sent. The customer's earlier access token stops working within a few minutes.